Three Claude API tools received a new version on the same day, June 11, 2026, and developers could adopt each one without sending a beta header. The dates embedded in the version names differ from that release day, so the exact strings matter. For the web fetch tool the new version was `web_fetch_20260318`, for the web search tool it was `web_search_20260318`, and for the code execution tool it was `code_execution_20260521`.